# How to give a Claude Code corporate launcher its own arguments

A corporate launcher is a script that an organization requires processes to start through. Claude Code sends the processes it starts from its own binary through such a script when you set `CLAUDE_CODE_PROCESS_WRAPPER` (v2.1.208 or later) or the equivalent `processWrapper` setting (v2.1.210 or later). Earlier versions ignore them and start processes unwrapped.

**1. Write the arguments after the path.** To hand the launcher a profile name, use a value such as `/opt/corp/launcher --profile cc`.

**2. Remove them in the script.** The launcher's own arguments arrive first, and the Claude Code command follows them. Strip the leading ones before the `exec` call and pass the rest along unchanged:

```bash
#!/bin/sh
if [ "$1" = "--profile" ]; then
  profile="$2"
  shift 2
fi
# Your organization's setup for "$profile".
exec "$@"
```

This script stores `cc` in `profile`, and `shift 2` drops both `--profile` and its value, so `"$@"` holds only the Claude Code command.

**3. Deploy the value.** Administrators can use managed settings to deliver the `env` block, with `CLAUDE_CODE_PROCESS_WRAPPER` in it, across a fleet. Windows machines ignore the variable and run every process unwrapped. A running background service and open `claude` sessions read the variable once at startup, so run `claude daemon stop --any` and restart the sessions.

**4. Check the result.** Run `/status` in a session and read the Self-exec entry, which shows the launch command Claude Code resolved from the value and warns when the running background service doesn't match it. From the shell, `claude daemon status` prints the same information.